**`.claude/settings.local.json` and saved approvals**

`.claude/settings.local.json` is where Claude Code stores the rule created when a "Yes, and don't ask again" approval saves permanently, such as for a Bash command or a WebFetch domain. The file used is the one at the root of the git repository, resolved through worktrees to the main checkout. Future sessions anywhere in that repository follow the rule, including sessions started in subdirectories and worktrees. Claude Code doesn't use the repository root in some cases, such as outside a git repository or on Windows.